An ID such as `wrph_01Kd3a1f3` is all a phase event gives you to identify its phase in Claude Managed Agents (beta), because the event has no phase name. To get the name, search the `phases` list from the run's `workflow_run.created` event for an entry with that `id`. Plan for the search to come back empty, since the API doesn't promise the ID is listed. Events such as `workflow_run.phase_started` also say which workflow run (an execution of an agent-written program) they belong to through `workflow_run_id`. The field holding the phase's ID is `workflow_run_phase_id`.